**Stopping a TypeScript MCP server from generating session IDs**

To make a Model Context Protocol (MCP) server written with the TypeScript SDK run statelessly, meaning that it creates no session ID, the developer gives the session ID generator option the value `undefined`. The option is named `sessionIdGenerator`:

```ts
sessionIdGenerator: undefined
```

This is the TypeScript form of stateless mode as quoted in SEP-2567, "Sessionless MCP via Explicit State Handles", created on 2026-03-11. A server that needs state across tool calls without a session passes explicit handles, such as a `basket_id` string, through its tool arguments.